Reviewing a teammate's twelve tool functions for a library catalog agent, Hana wonders whether each one needs its own exception handling or whether some can be left bare.

In the Claude Agent SDK, a failure in a custom tool handler reaches Claude in one of two ways. An uncaught exception is converted by the SDK's in-process MCP server into an error result with the raw message. A caught error is returned with `isError: true` (TypeScript) or `"is_error": True` (Python) and a message the developer wrote. After either one, Claude has the same options: retry, try a different tool, or explain the failure.

Hana's review question for each handler is therefore whether the raw exception message gives Claude enough to act on. Where it doesn't, the handler should catch the error itself and describe what went wrong.